**Design note: null and omission in a Managed Agents update client for Amazon Bedrock**

Our client wraps Update Session, `POST /anthropic/v1/sessions/{session_id}`, for Claude Managed Agents on Amazon Bedrock (beta). Null means something different for each field, so the serializer must keep "unset" distinct from "null" and must leave unset fields out of the body.

For `title`, null is harmless: the title stays as it was. A real value is a human-readable string, and we validate it at 1 to 500 characters before sending.

For `agent.tools` and `agent.mcp_servers`, null is destructive. It clears the list, exactly as an empty array does. Omission preserves the list, and any array we send replaces the old one entirely. The client therefore builds the complete list before sending it.

For `metadata`, the update works key by key. A string adds or replaces that key, a null value deletes that key, and leaving out the field keeps everything. The client never sends null for the whole field, because that does not clear it.

For `budget`, the session's enforced spend ceiling, null removes the budget permanently. There is a further hazard: where the service does not support this field, any request containing it, including `"budget": null`, fails with a 400 error naming `budget` and saves nothing. Retrying is pointless, so the retry logic excludes this case. The client instead resends the remaining changes without `budget` and tells the caller that the budget was left as it was.